**Hooks and subagents in the Claude Agent SDK**

Hooks in the Claude Agent SDK come in two kinds, and both fire inside subagents, the agents that handle a delegated subtask in a fresh context. Filesystem hooks, which are defined in `settings.json` and loaded through `settingSources`, fire in the main agent and in any subagents it spawns. Programmatic hooks, the callbacks passed to `query()`, fire inside subagents as well.